**Name collisions between code-defined and file-defined subagents**

An agent file in `.claude/agents/` can be valid and still not appear in a Claude Agent SDK application, because an agent defined in code has taken its name. In such a collision the code-defined agent wins. To find the cause, compare the file's agent name with the names passed to `query()` through `agents`. Here, in TypeScript, the entry takes precedence over a filesystem agent named `doc-reviewer`.

```typescript
const options = {
  allowedTools: ["Read", "Grep", "Agent"],
  agents: {
    "doc-reviewer": {
      description: "Reviews documentation files",
      prompt: "You review documentation without modifying it.",
      tools: ["Read", "Grep"]
    }
  }
};
```